`POST /v1/messages` is the endpoint of the Messages API, one of the APIs that make up the Claude API at `https://api.anthropic.com`. A request to it sends messages to Claude for conversational interactions. It has two neighbors under the same path with different jobs: `/v1/messages/batches` for asynchronous batch processing and `/v1/messages/count_tokens` for counting tokens.

```http
POST /v1/messages
```